Offboarding scripts often start from an email address, while the Claude Admin API's member update and removal calls take a user ID. Listing the organization's members links the two, because each returned user has `email`, `id` and `role` fields. In the Python SDK the listing comes from `client.organization.users.list(limit=10)`, and iterating over it continues past the first ten members.

```python
client = anthropic.Anthropic()

for user in client.organization.users.list(limit=10):
    if user.email == "user@example.com":
        print(user.id, user.role)
```